**Two teammates, two error texts, one rule**

At an aquarium-supply retailer, Chen and Bea each try the command that connects their Google Cloud project to Anthropic. Chen's terminal says "do not belong to a permitted customer". Bea's says "not in permitted organization". They start filing two separate bugs.

One cause explains both. When a Google Cloud project is being linked in Claude Platform's Verification Portal, either wording points to a domain-restricted sharing policy, a Google Cloud rule that allows IAM grants only to members of the organization. The project has to grant a role to Anthropic's verifier service account, which the command names, and the policy stands in the way.

A single request covers it: the Google Cloud organization admins let the project make that grant, and then the command is run again.